A help desk supervisor at a school district wants an internal tool for common Zoom tickets: a teacher forgot a login secret, changed their address after a name change, needs an account state changed, wants a new photo, or asks what they are allowed to do. Her developer needs a permission for each ticket type.

The granular OAuth scopes reference in the partner-built Zoom plugin (anthropics/knowledge-work-plugins) gives a separate scope, the OAuth permission string for an endpoint, for each action:

```
Update a user's password          user:update:password
Update a user's email             user:update:email
Update user status                user:update:status
Get user permissions              user:read:list_permissions
Upload a user's profile picture   user:write:profile_picture
```

All five come in unsuffixed, `:admin` and `:master` variants, for example `user:update:password:admin` and `user:update:password:master`. The picture upload uses the verb `write`, while password, email and status changes use `update`.